# Measuring MCP server instructions in the TypeScript Agent SDK

Connected MCP servers can supply usage notes, and Claude Code adds those notes to the session's context. These notes are the MCP server instructions, and they cost tokens. In the TypeScript Agent SDK (`@anthropic-ai/claude-agent-sdk`), `getContextUsage()` reports that cost as a total and as a per-server breakdown.

The total lives in `categories`, the array of per-category token counts, where the `mcp_instructions` row counts the instruction tokens. A row can carry an `id`, an identifier such as `mcp_instructions`, `messages` or `memory_files`, on Agent SDK v0.3.304 or later. Matching on `id` selects a single row, while matching on `kind` groups rows. A later Claude Code version can send an `id` that your installed types don't list, so code should handle an unrecognized `id` as though it were absent.

```typescript
// q is the Query object that query() returned
const usage = await q.getContextUsage();
const row = usage.categories.find((c) => c.id === "mcp_instructions");
```

Here `row` is `undefined` if no connected server supplies instructions, so check it before reading `row.tokens`.

The breakdown lives in the response's `mcpInstructions` field, which also requires Agent SDK v0.3.304 or later. It contains one `{ serverName, tokens }` entry for each connected MCP server that supplies instructions, and it is an empty array when none does. The `tokens` values are estimates, and together they add up to the `tokens` of the `mcp_instructions` row. Each `serverName` equals the `name` that `mcpServerStatus()` reports for that server, which lets you line the two results up.

```typescript
for (const entry of usage.mcpInstructions ?? []) {
  console.log(entry.serverName, entry.tokens);
}
```